**Q: I was told every model-related setting in Claude Desktop on 3P works with the Admin Console. Does that include the model catalog?**

It doesn't. Two Connection keys in Claude Desktop on 3P (third-party) concern the model catalog: `modelCatalogEnabled`, named "Model catalog metadata" in the app, and `modelCatalogUrl`, named "Model catalog URL". Neither has the Admin Console badge that marks a managed-configuration key as also working with Admin Console deployments.

The mix-up is easy to make, because neighboring model keys such as `modelDiscoveryEnabled` and `inferenceModels` do have the badge. For the two catalog keys, count on the standard routes: an MDM profile, the local configuration file or a bootstrap server, unless a key's label says otherwise.